# Checklist for a CI machine where `ANTHROPIC_API_KEY` is always set

A build machine exports `ANTHROPIC_API_KEY` for every job, and the jobs call the Claude API through a gateway that reads `X-Api-Key`. After the move to API version `2026-10-21`, Anthropic's tools send a key from that variable as `Authorization: Bearer <key>`. Work through each job.

**`ant` CLI 2.0.0 jobs**
- Run a command with `--debug` and look for `Authorization: Bearer <REDACTED>` in the request log, where `X-Api-Key: <REDACTED>` used to be.
- Piping the key to `--api-key-stdin` makes no difference to the header.
- If `--base-url` or `ANTHROPIC_BASE_URL` points at the gateway, change the gateway to read `Authorization`.

**C# jobs (`Anthropic` v13) that keep the old header**
- Supply the key through `ExtraHeaders = new Dictionary<string, string> { ["X-Api-Key"] = apiKey }` in `ClientOptions`.
- Confirm that `ApiKey = null` and `AuthToken = null` are both present. They block credentials found in `ANTHROPIC_API_KEY` and `ANTHROPIC_AUTH_TOKEN`.

**Go jobs that keep the old header**
- Confirm that `anthropic.NewClient` receives `option.WithHeader("X-Api-Key", apiKey)` together with `option.WithHeaderDel("Authorization")`. The deletion stops the machine's environment key from riding along.
- Expect no hand-set `X-Api-Key` on requests from `environments.WorkPoller` or `environments.EnvironmentWorker`, which are given their own key.

**TypeScript jobs (`@anthropic-ai/sdk` v1) that keep the old header**
- Confirm the constructor reads `new Anthropic({ apiKey, defaultHeaders: { "X-Api-Key": apiKey, Authorization: null } })`. The `null` keeps the key from also appearing in `Authorization`.
- Remember that the environment work poller and worker, having their own key, skip both of these default headers.